**Extra passes over an answer (Claude Managed Agents, beta)**

An extra pass is any model work that redoes, grades or votes on an answer already produced. It can come from a roster of additional solvers, checkers, voters or auditors, or from the client through a re-check loop, another session or another model call. A Claude Managed Agents agent that takes questions one at a time, such as document Q&A, a tutoring solver or a support agent, should have none and work out each answer itself. High accuracy requirements don't change this, since every pass multiplies the cost of every answer. A developer who explicitly wants a checker can build one and should account for that added cost.